**Installing Claude Code plugins in a GitHub Actions run**

To have plugins available when Claude Code runs in a workflow, a step using the Claude Code Base Action can install both plugin marketplaces and individual plugins. Marketplaces are identified by their Git URLs, written one per line in the `plugin_marketplaces` input. Individual Claude Code plugins are identified by name, again one per line, in the `plugins` input. A step is not required to set either, as each defaults to `''`.